**Architecture proposal: one credential per automation job on the Claude Admin API**

We run three jobs against our Claude Console organization. Their writes are *sensitive actions*, which take an `org:admin` access token by default. Paths follow `/v1/organizations`.

**Job 1, roster mirror.** It copies members and roles from our identity provider, using `POST /invites`, `POST` and `DELETE /users/{user_id}`, `POST /workspaces/{workspace_id}/members`, and `POST` and `DELETE /workspaces/{workspace_id}/members/{user_id}`. It also enables API keys, with `POST /api_keys/{api_key_id}/enable` (the other route is `POST /api_keys/{api_key_id}` with `"status": "active"`).

*Proposal:* an `org:admin` token from a federation rule. Such a token cannot manage admins, which suits this job. A mirror whose credential can manage admins is able to remove them or strip their role, so that arrangement would require checking how the script treats admins.

**Job 2, security settings.** It replaces the IP allowlist with `POST /ip_allowlist` and turns the Compliance API on or off with `POST /compliance_settings`. Each affects how the organization is protected or monitored.

*Proposal:* an `org:admin` access token. The job never needs to act on admins.

**Job 3, admin changes.** These are rare.

*Proposal:* no automation. An admin signs in with the `ant` CLI and uses the resulting token; while IP allowlisting is on, it must be used from a listed address. Since Job 2 replaces that list, it should keep the addresses our admins work from.

**Rejected: an API key for Job 3.** A key manages admins only if an admin turns on the exception for API keys, and a personal or service account key also needs a linked account that is an admin. With the exception on, whoever finds a leaked key can perform sensitive actions too.